Developers choosing a Claude model for schema-following responses have twenty model IDs available. The Haiku choices are `claude-haiku-4-5-20251001` and `claude-haiku-5-5`. Sonnet offers `claude-sonnet-4-6`, `claude-sonnet-5`, `claude-sonnet-5-5`, and `claude-sonnet-5-6`. In the Opus family, the options are `claude-opus-4-5-20251101`, `claude-opus-4-6`, `claude-opus-4-7`, `claude-opus-4-8`, `claude-opus-5`, `claude-opus-5-5`, and `claude-opus-5-6`. Mythos includes `claude-mythos-preview`, `claude-mythos-5`, `claude-mythos-5-1`, and `claude-mythos-5-2`, while Fable covers `claude-fable-5`, `claude-fable-5-1`, and `claude-fable-5-2`. All of these models support structured outputs on Claude Platform.